**Watching Claude request spans in a terminal from Go**

Before wiring up an observability platform, a Go developer may want to read spans for Anthropic SDK requests directly in the terminal. If the program has no OpenTelemetry SDK so far, that takes two import paths under `go.opentelemetry.io/otel`, fetched with a single `go get`:

```bash
go get go.opentelemetry.io/otel/sdk go.opentelemetry.io/otel/exporters/stdout/stdouttrace
```

The first path brings the OpenTelemetry SDK; the second is the exporter that prints to stdout, `stdouttrace`.